**Auto-memory in Claude Code**

Auto-memory is where Claude automatically saves useful context in Claude Code, a behavior that began in version 2.1.59 on February 26, 2026. The `/memory` command manages it.

```
/memory
```

Two days later, version 2.1.63 (February 28, 2026) changed its scope for people who use git worktrees: auto memory and project configs became shared across the worktrees of the same repository.